**Q: Zoom App broken. What do I pin down before debugging?**

Three things, according to the Zoom Apps SDK forum checklist in the partner-built Zoom plugin for Claude, which calls them "Fast Routing Questions (Ask First)".

The first is the running context, meaning where the app is running: `inMeeting`, `inMainClient`, `inWebinar`, `inImmersive` and so on. The second is the SDK loading style, which is either an NPM import or the CDN, where the SDK appears as `window.zoomSdk`. The third is the Marketplace configuration, which covers the domain allowlist, the scopes and the required capabilities.

Some answers lead directly to a known problem in the same checklist. CDN loading is tied to the "zoomSdk redeclaration" failure, and a domain missing from the allowlist is a common cause of a blank panel.